**Which Zoom Marketplace setting does which job**

Making a Zoom app installable is the job of **Activation** in the Zoom App Marketplace portal. Turning on the Meeting SDK, Video SDK or Webhooks is done under **Feature**, and OAuth permissions are set under **Scopes**. A developer looking for the Client ID/Secret or the SDK Key/Secret finds them in **App Credentials**. These four make up App Configuration, as listed in the Marketplace reference of the partner-built Zoom plugin for Claude in Anthropic's `knowledge-work-plugins` repository.